Which API provider a conversation may have used is recorded by the Claude Agent SDK for TypeScript in both transcripts and session stores. Release 0.3.337 introduced the record, and `forkSession` carries it over to a forked session. Code that reads transcripts or session stores finds it in entries named `api-request-route`.